**How to convert spectrophotometer and qPCR files with allotropy**

These steps follow the instrument-data-to-allotrope skill in the Bio-Research plugin of Anthropic's knowledge-work-plugins repository. The skill converts instrument data to ASM, its Allotrope output, and relies on native parsers in the allotropy Python library for the instruments it lists. Each parser has a Vendor enum value.

1. **Check whether the file is a NanoDrop export.** The pattern the skill tries to match is the headers "Sample Name", "Nucleic Acid Conc.", "A260" and "A280", together with 260/280 and 260/230 ratio columns.

2. **Choose the UV-Vis enum.** Thermo Fisher's three NanoDrop models are listed separately. NanoDrop One uses `THERMO_FISHER_NANODROP_ONE` for .csv or .xlsx, NanoDrop Eight uses `THERMO_FISHER_NANODROP_EIGHT` for .tsv or .txt, and NanoDrop 8000 uses `THERMO_FISHER_NANODROP_8000` for .csv. The category also includes Unchained Labs Lunatic (`UNCHAINED_LABS_LUNATIC`, .csv or .xlsx) and Thermo Fisher Genesys 30 (`THERMO_FISHER_GENESYS30`, .csv).

3. **For qPCR/PCR data, choose among four enums.** Applied Biosystems QuantStudio takes `APPBIO_QUANTSTUDIO` (.xlsx), while QuantStudio Design & Analysis takes `APPBIO_QUANTSTUDIO_DESIGNANALYSIS` (.xlsx, .csv). Bio-Rad CFX Maestro is `BIORAD_CFX_MAESTRO` (.csv, .xlsx), and Roche LightCycler is `ROCHE_LIGHTCYCLER` (.txt).

4. **Run the conversion.** Import `Vendor` from `allotropy.parser_factory` and `allotrope_from_file` from `allotropy.to_allotrope`, then pass a file name and an enum value. The skill's own example uses `Vendor.BECKMAN_VI_CELL_BLU`; the version below substitutes NanoDrop One. Looping over `Vendor` lists all supported vendors.

```python
from allotropy.parser_factory import Vendor
from allotropy.to_allotrope import allotrope_from_file

for v in Vendor:
    print(f"{v.name}: {v.value}")

asm = allotrope_from_file("data.csv", Vendor.THERMO_FISHER_NANODROP_ONE)
```